`grant_type=authorization_code` is the grant used when an app in Zoom User Authorization OAuth trades an authorization code for tokens. As the Zoom plugin's OAuth flows guide shows it, the app POSTs a form-encoded body to `https://zoom.us/oauth/token` that also carries `code` and `redirect_uri`, and authenticates with a Basic header built from base64 of `CLIENT_ID:CLIENT_SECRET`. Here `qs` is the `query-string` package.

```javascript
const response = await axios.post(
  'https://zoom.us/oauth/token',
  qs.stringify({
    grant_type: 'authorization_code',
    code: code,
    redirect_uri: process.env.ZOOM_REDIRECT_URL
  }),
  {
    headers: {
      'Authorization': `Basic ${Buffer.from(
        `${process.env.ZOOM_CLIENT_ID}:${process.env.ZOOM_CLIENT_SECRET}`
      ).toString('base64')}`,
      'Content-Type': 'application/x-www-form-urlencoded'
    }
  }
);
```